**Turning memory off for one Claude chat**

Memory in Claude can be turned off for a single chat only. This is useful for testing whether an instruction carries over between chats. Start a new chat and, if memory is on, switch it off for that chat before sending the first message. The chat should be empty, with no earlier messages in it. The Help Center explains how to turn memory off this way.